Placeholders are the stand-in records of the Compliance API's daily Security posture check. That check compares the attestation activities your security information and event management (SIEM) system has stored from the Activity Feed with the current results of the Security posture endpoint. When one side lacks something, a placeholder takes its place. You hold placeholders separately from your stored activities, so the two kinds of record are never mixed.